**Someone on my team asked to get our plugin listed publicly. Does that kind of thing leave a trace in the compliance activity log?**

It does. A request to list a plugin in the public plugin directory is called a plugin directory submission, and the Claude API's compliance feed (`GET /v1/compliance/activities`) tracks these on the API platform with three activity types:

- `platform_plugin_directory_submission_created`
- `platform_plugin_directory_submission_updated`
- `platform_plugin_directory_submission_deleted`

All three carry a `submission_id`, shaped like "psub_01HX...", so you can follow a single submission from its creation through later updates to its deletion. Each record also has an `actor` showing who or what made the change.